`access_level` and `reason` are fields on two different session share activities in the Claude Compliance API feed, `GET /v1/compliance/activities`. `access_level` belongs to `session_share_created` (the `SessionShareCreated` object) and gives the access level granted for the share. `reason` belongs to `session_share_revoked` (the `SessionShareRevoked` object) and states why the share was revoked. Both are strings, both are optional, and either one can be null.